**Q: Enterprise Frontier Safeguards: what is it?**

According to Anthropic's enterprise guide to securing coding agents, Enterprise Frontier Safeguards combines the privacy of zero data retention with what Anthropic calls "state-of-the-art safeguards for detecting misuse across highly capable models." Data can be encrypted with the customer's own keys and kept in storage the customer controls for a limited time. The guide, dated November 23, 2026, described the offering as rolling out in phases. It appears there among the ways Claude Code supports the security expectations that organizations already place on their SaaS providers.